**Running several legal plugins from claude-for-legal. Do I have to retype our company background for each one?**

No, you can copy it. In the AI Governance plugin (`ai-governance-legal`) from Anthropic's claude-for-legal repository, the practice profile is stored in this file:

```
~/.claude/plugins/config/claude-for-legal/ai-governance-legal/CLAUDE.md
```

By convention, the first block of that file is the section headed `## Company profile`. The plugin's README says that if you run other `-counsel` plugins, you can copy that section across rather than re-entering the same context. Since it sits at the top of the file, open the profile and take the first block.